**Q: Claude Code on Windows refuses a CLAUDE.md include whose path starts with `\??\`. Bug?**

It's deliberate. Paths of the `\??\` form are Windows NT-namespace paths, and Claude Code 2.1.234 (August 17, 2026) started rejecting them as a security measure. The rejection covered five kinds of file access:

- remote file reads
- session restore
- CLAUDE.md includes
- workflow scripts
- file uploads

These were the remaining pre-approval file accesses, meaning accesses that happen before you approve anything, and the release hardened them against the NTLM credential-leak vector. An include written as an NT-namespace path is therefore rejected on 2.1.234, so write that path without the `\??\` form.